# Glossary: the vocabulary of Resumable Messages

These terms describe Resumable Messages, a beta Claude API feature whose beta header is `resumption-2026-10-08`.

**Pause.** A stop partway through a turn, such as at `max_tokens` or the server timeout. Streaming is not a precondition: a request with the feature enabled can pause whether or not it streams.

**Resumption object.** The value at `stop_details.resumption`. Its `type` is `available` when the turn can be resumed, and the object then holds the `token`: `{"type": "available", "token": "..."}`. The other types are `unavailable` and, at a refusal, `available_on_other_model`. Because more types can be added, code tests for `available` instead of ruling out the others.

**Complete block.** A content block that finished before the pause. Complete blocks are in `content`, which is empty if none finished.

**Incomplete block.** The block that was cut off at `max_tokens` or the server timeout. It is shown from its start in the list `incomplete_content`. That list is empty if the response stopped between blocks or inside a `redacted_thinking` block.

**Incomplete type.** The type of an `incomplete_content` item, formed by putting `incomplete_` in front of the block's own type. The current values are `incomplete_text`, `incomplete_thinking`, `incomplete_connector_text`, `incomplete_tool_use`, `incomplete_server_tool_use` and `incomplete_mcp_tool_use`, and new ones can be added. No such type exists for `redacted_thinking`.

**`incomplete` flag.** A field of the stream event `content_block_stop`. The value `true` marks a block that the client must leave out of `content`.

**`replayed` flag.** A field of the stream event `content_block_delta`. The value `true` marks output that the paused response had already returned.